**Q: Why did Claude's web fetch tool open the links I pasted but not a URL that Claude composed itself?**

Web fetch accepts only URLs that have already appeared in the conversation, and they have to come from one of three places:

- a user message
- a client-side tool result, meaning output from a tool that your application runs
- an earlier web search or web fetch result

Your pasted links fall under the first item. A URL that appears only in Claude's own output matches none of the three, so it cannot be fetched. The restriction exists to minimize data exfiltration, and you can tighten it with the `url_sources` parameter, which stops client-side tool results from counting as a source. Some exfiltration risk remains even with these limits in place.